A small game studio has three people on three operating systems: an artist on a Mac, a producer on Windows, and a programmer on Linux. Each wants a Claude-made sprint tracker to run in its own desktop window, and the producer wonders whether their plans and software versions qualify.

Installing artifacts as apps is rolling out in beta on the Free, Pro, Max, Ultra, Team, and Enterprise plans. The version requirement depends on the computer. The artist needs Claude for Mac version 6.28899.0 or later, and the producer needs Claude for Windows version 6.28899.0 or later. On Linux, the programmer needs version 18.19841.1 or later.

On a Team plan the feature is on by default, though full access to the computer stays off until an admin enables it. On an Enterprise plan an owner must turn the feature on first.